**Secrets to provision for three PHP Claude clients**

*Ops person here, not a PHP dev. Our apps use the Claude API directly, Amazon Bedrock and Microsoft Foundry. Can I set one Anthropic key everywhere and be done?*

One variable won't serve all three, because each client in Anthropic's PHP SDK looks for something different:

- `Anthropic\Client` (Claude API) reads `ANTHROPIC_API_KEY`, or another configured credential such as an `ant auth login` profile.
- `Foundry\Client` (Microsoft Foundry) reads its key from `ANTHROPIC_FOUNDRY_API_KEY`.
- `MantleClient` (Amazon Bedrock) reads AWS credentials from the environment.

The Bedrock app has a build requirement too. Reading AWS credentials from the environment depends on an extra package, so ask the developers to confirm that they ran `composer require aws/aws-sdk-php`.